**The environment selector and its WSL group**

The environment selector in Claude Code Desktop on Windows lists installed WSL 2 distributions under **WSL**. It is the control to use for starting a WSL session whenever the prompt box is somewhere other than the middle of the window. Start a new session in the Code tab, open the selector, and choose a distribution for the session to run inside. The selector sits under the prompt box, or above it in the earlier layout.